# Where the IP Counsel Plugin stops: a comparison by task

Anthropic's claude-for-legal repository includes the IP Counsel Plugin (`ip-legal`), whose outputs are drafts for attorney review. The point at which the plugin hands work to a person differs by task.

| Task | What the plugin does | Where it stops | Who takes over |
|---|---|---|---|
| Cease-and-desist (C&D) letter, `/ip-legal:cease-desist` | It drafts the letter and surfaces the approval matrix entry. | It sends nothing itself. | The approver |
| Trademark clearance, `/ip-legal:clearance` | It performs first-pass triage and produces a research package. | It gives no clearance opinion. | An attorney |
| Freedom-to-operate (FTO) triage, `/ip-legal:fto-triage` | It performs first-pass triage and produces a research package. | It gives no clearance opinion. | An attorney |
| Open source review, `/ip-legal:oss-review` | It flags license obligations and incompatibilities. | It does not approve commercial use. | Engineering and legal together |
| Patent claim drafting | It does not do this work. | The task is intentionally out of scope. | A patent prosecution specialist |

The approval matrix is one of the things that the plugin's setup interview asks about. The cease-and-desist skill waits for the approver because, in the words of the plugin's README, "Sending a C&D starts a fight."

FTO triage asks whether a product is blocked by someone else's patent. For both clearance and FTO triage, the README says that the skill states its first-pass status on every run.

Patent claims are the one row with no skill at all. The plugin is meant to work alongside a patent prosecution specialist, and it does not replace one.